**Q: I set `readOnlyHint: true` on my Agent SDK tool as a safety measure. That guarantees it can't write files, doesn't it?**

No. In the Claude Agent SDK, tool annotations such as `readOnlyHint`, `destructiveHint`, `idempotentHint` and `openWorldHint` are metadata, not enforcement. A tool marked `readOnlyHint: true` can still write to disk if its handler, the function that runs when Claude calls the tool, contains code that writes. This holds in both TypeScript and Python.

What `readOnlyHint` does control is whether the tool can be called in parallel with other read-only tools. Keep each annotation accurate to the handler: if the handler modifies its environment, leave `readOnlyHint` at its default of `false`, and revisit the annotation whenever you change what the handler does.